`syncClaudeAiPlugins` is a Boolean Claude Code setting that governs whether the plugins enabled for your claude.ai account are downloaded in terminal sessions where you sign in with that account. Claude Code saves these plugins in `~/.claude/plugins/synced/` and loads each of them under the name `<name>@synced`. The key is unset by default, so syncing happens without any configuration, and writing `true` has the same effect as leaving it out. Only `false` turns the download off. The setting requires Claude Code v2.1.273 or later.